Two requests land on Femi's desk at a property management company in the same week. The product team asks whether their PHP library supports threaded Claude messages, and the finance lead asks whether the monthly spending script still relies on the current kind of report.

One release of the Anthropic PHP SDK speaks to both. Version 1.2.0, published on 2026-10-23, added support for message threads, so the product team needs that version or a later one. It also added usage and cost reports by dimension and marked the older reports as legacy.

For the finance script, Femi should check which report it calls. If it was written before 2026-10-23, it uses the older usage and cost reports that 1.2.0 labeled legacy, and the reports by dimension are the newer ones to build on.